**What to put in the risk column of a change request**

*Question:* I'm filling out a change ticket for taking self-hosted Claude Managed Agents to 0.20.0. The form asks whether the change is reversible. What's the honest answer?

*Answer:* Write that it is not cleanly reversible. The upgrade to 0.20.0 includes a migration, meaning a change to the database schema, and that migration can't be undone. Rolling back might require restoring a database backup, and a restore loses everything written after the backup was taken. List that data loss as the risk. For the mitigation field, note that the old release's archive, images and settings are kept after the new release is prepared, since a rollback depends on having them. This applies to Kubernetes and Docker Compose deployments both.